**Questions from a finance lead about Claude plan API credits**

Claude Max, Ultra, and Team plans include monthly credits for the Claude API, delivered to a Claude Console organization that is linked to the plan. These answers cover how the credits interact with the organization's billing. The credits apply only to the Claude API and aren't available on any cloud platform.

*If the plan credits pay for a request, is that request exempt from our monthly spend cap?*
No. Rate limits and spend limits work the same way with or without the credits. Every dollar of usage paid from the included credits counts toward the organization's monthly spend cap.

*Do the cap and the credits reset together?*
Not necessarily. The spend cap starts over on the first day of each calendar month. The credits refresh with the plan's billing cycle, or monthly on an annual plan. A plan that renews on the 19th therefore has its credits refresh on a different day from the cap.

*What pays for requests once the included amount is spent?*
If the organization holds credits it bought, requests keep working and draw on those. Auto-reload is a setting that tops up the purchased balance; when it is turned on, it adds credits to that balance.

*We receive invoices through Anthropic sales. Does that change anything?*
For an organization invoiced through Anthropic sales, usage that goes past the plan's API credits is billed in the usual way.

*Where do I see how much has been spent?*
Open the Cost page in the Claude Console at `platform.claude.com/spending/cost`, which tracks Claude API spend.